The Cyber Verification Program is an example of an Anthropic program for which an end customer can be approved. An end customer is a person or company that uses Claude through a developer's product or platform. Approval for a program of this kind belongs to that end customer. The platform carrying their Claude API requests does not own it.